**How to redact a memory version on Amazon Bedrock**

Redacting a memory version on Amazon Bedrock starts from the path that identifies that version, made of the memory store's ID and the version's ID. The caller adds `/redact` to the end of that path and sends the request as a POST, not a GET.

```
POST /anthropic/v1/memory_stores/{memory_store_id}/memory_versions/{memory_version_id}/redact
```

In the Claude API reference, where it is listed as a beta Amazon Bedrock endpoint, this operation is named Redact a Memory Version.